Moving a multi-turn application from Claude Haiku 4.5 to Claude Haiku 5.5 changes what happens to old thinking on the Claude API: the first model has previous turns' thinking blocks stripped, and the second keeps them by default. A developer who wants the opposite of a model's default, whether that means retaining the blocks or removing them, uses thinking block clearing.